**Building a transcript viewer for a multi-model Claude agent. Which block types hold the pre-call commentary and the reasoning between calls?**

Check two block types for commentary. A remark Claude makes before a tool call arrives as a `text` block or, on some models, as a progress update inside a `thinking` block. Reasoning between tool calls always appears in thinking blocks on these models:

- Claude Sonnet 5.6 and Claude Sonnet 5.5
- Claude Opus 5.6, 5.5, 5, 4.8, and 4.7
- Claude Fable 5.2, 5.1, and 5
- Claude Mythos 5.2, 5.1, 5, and Claude Mythos Preview

That list says where such reasoning lands when it occurs. A Claude API request that only processes tool results can still skip thinking, so the viewer should cope with steps that have none.